The Porkbun MCP server provides tools that read how a domain is configured. Among them are `get_nameservers`, `list_dns_records`, `list_dnssec_records`, `list_url_forwards`, `list_glue_records`, `list_transfers`, `get_transfer_status`, `get_ssl_bundle` and `get_contacts`. The server is Porkbun's official one for AI agents, and these tool names appear on its plugin listing in the Claude marketplace.